Part of what `read:org_audit` covers is still in beta. On an Enterprise Admin API key, this read-only audit scope can call each `GET` endpoint of the Connectors API, and it can call the read endpoint of the IP allowlist. Both sets of endpoints carry the beta label. The scope grants nothing for changing either one, so approving connector requests or replacing the allowlist falls outside it.